**Q: Building a dashboard. I want a headroom chart: advisor tokens used per consult versus the cap. What field feeds it?**

Read `usage.iterations` in the Messages API response. With the advisor tool (beta, type `advisor_20260301`), where your executor model consults a stronger advisor model, each consult has a corresponding `advisor_message` entry there. Its `output_tokens` value is the size of that call's output.

Compare that value with the `max_tokens` on your advisor tool definition to see how close the call came. The cap covers thinking plus text and applies to each call independently, so chart every `advisor_message` entry against the full cap without summing them. For calls that actually reached the limit, the result block also shows `stop_reason: "max_tokens"`.